A podcast-editing service gives every episode its own agent session in a fresh container on the company's machines. So far the team has rebuilt the container image for each episode just to bake in the transcript, which is slow and clumsy.

Claude Managed Agents, currently in beta, has a three-step way to stage files for a self-hosted sandbox, meaning one that you launch on your own infrastructure. It is needed because Anthropic doesn't mount files there.

1. When creating the session, put a file reference, such as the transcript's S3 path, in the session's `metadata` field.
2. In the spawn script or `--on-work` handler (the code that the `ant` CLI calls for each claimed work item), retrieve the session with `GET /v1/sessions/{session_id}` and read `metadata`.
3. Stage the transcript into the working directory before any tool runs.

One image can then serve every episode.